**Listing or updating attendee actions for an event or a session**

Which Zoom path handles attendee actions depends on the level. For one session, the path includes both identifiers, and GET maps to `ListSessionAttendeeActions` while PATCH maps to `UpdateSessionAttendeeActions`:

```
/zoom_events/events/{eventId}/sessions/{sessionId}/attendee_action
```

For the event as a whole, only `eventId` is needed, with GET as `ListEventAttendeeActions` and PATCH as `UpdateEventAttendeeActions`:

```
/zoom_events/events/{eventId}/attendee_action
```

The Zoom plugin in Anthropic's `knowledge-work-plugins` repository files these four Zoom Events API operations under the Attendee Actions tag.